**Error after editing `tools:` through `runner.params` in Ruby**

*I understood that anything in `runner.params` could be edited for the next request. I changed `tools:` there on the Anthropic Ruby SDK's beta tool runner and got `Anthropic::Errors::Error`. Why?*

Your runner is on a message thread, which is how `client.beta.messages.tool_runner` keeps its conversation by default. On a thread, changing `tools:` through `#params` makes the runner raise `Anthropic::Errors::Error`.

The edit still works if you pass `thread: false`, which sends the whole history with every request, but it misses the prompt cache. The alternative is `#add_tools` and `#remove_tools`, which send a tool change as a message and leave `tools:` untouched. They require `betas: ["inline-tools-2026-09-15"]`, which you must pass yourself because the runner doesn't add it.